**Seeing what Claude answered for each test case**

After an evaluation completes, a developer usually wants to read each of Claude's answers next to the test case that prompted it and the score it was given. The pipeline in Claude Academy's "Claude with Amazon Bedrock" course already stores those three items per execution, under the keys `output`, `test_case` and `score`, so displaying the array as formatted JSON is enough. In Python that takes a single `print` of `json.dumps` with an indent of 2:

```python
results = run_eval(dataset)
print(json.dumps(results, indent=2))
```